**Calling Claude from an existing Java backend**

Priyanka maintains an order-management service for a furniture wholesaler, written entirely in Java. She wants it to ask Claude to draft replies to customer messages, and her first prototype assembles HTTP requests by hand and picks through JSON strings.

The Anthropic SDK for Java is built for her case: it provides access to the Claude API from Java applications. She adds the library `com.anthropic:anthropic-java` to her build, runs on Java 8 or later, and works with Java classes for the request and the reply.

```java
AnthropicClient client = AnthropicOkHttpClient.fromEnv();

MessageCreateParams params = MessageCreateParams.builder()
    .maxTokens(1024L)
    .addUserMessage("Hello, Claude")
    .model(Model.CLAUDE_OPUS_5_6)
    .build();
Message message = client.messages().create(params);
```

The first line reads its configuration from the `ANTHROPIC_API_KEY` environment variable, so she sets that variable before starting the service.